**I have a Claude project open right now and want it gone. Do I need to go back to the Projects page to remove it?**

No, you can delete it from inside the project. Click the three dots ("..." button) next to the star, select "Delete," and then confirm in the pop-up by clicking "Yes, delete."

There's one exception: if the project you're in is archived, you won't see the option, because archived projects can't be deleted. Unarchive it first by clicking the three dots in the upper right corner and confirming the unarchive, and then delete it. If you may need to reference the project later, archiving is the better fit.